**Q: Which endpoint and scope return the instructions that members save in claude.ai and Cowork? Do I need a new key?**

Your existing Compliance Access Key works, with the `read:compliance_user_data` scope. The Compliance API call is:

```
GET /v1/compliance/organizations/{org_uuid}/user_preferences
```

It returns the text that each member saved as **Instructions for Claude** in claude.ai and as **Global instructions** in Cowork. The endpoint was announced on October 15, 2026, in beta for Claude Enterprise organizations.

An empty result isn't proof that nothing was saved. On January 5, 2027, the endpoint began withholding instructions for some members who were part of a domain claim or had started moving personal account data into an organization.